**Q: What's the bar for "enough context" in doc-coauthoring? Questioning could go on forever otherwise.**

Anthropic's doc-coauthoring skill, in the anthropics/skills GitHub repository, sets an exit condition for its first stage, Context Gathering. Sufficient context has been gathered when Claude's questions show understanding, which the skill describes as the point "when edge cases and trade-offs can be asked about without needing basics explained." The skill then has Claude ask whether you have more context to provide or whether it's time to move on to drafting the document. If you want to add more, Claude is to let you. When you're ready, it proceeds to Stage 2, Refinement & Structure.